# Design note: getting organization policy into Claude Code cloud sessions

**Context.** Our developers use Claude Code locally and are starting to use cloud sessions. A cloud session does not run on the developer's computer. It runs in a cloud environment with its own fresh clone of the repository and reads only a subset of the settings files a local session would. We need to know which delivery route for managed settings, the settings an organization deploys, actually arrives there.

**Device-level delivery.** The `managed-settings.json` files and MDM profiles on developer devices never reach a cloud session. We cannot count on them for cloud work.

**Server-managed settings.** These do reach cloud sessions. Coverage is defined per surface, so we must confirm that the cloud sessions our teams use are among those that receive them.

**Self-hosted environments.** A self-hosted environment has one more source: it also reads the managed settings file contained in its runner image. Whether that file applies is decided by Claude Code's rules for combining managed sources, so placing a file in the image does not guarantee that it takes effect.

**Repository files as a substitute.** Putting rules in each repository's `.claude/settings.json` has a gap. In an Anthropic-hosted environment, a session holding several repositories starts above the clones and takes only `enabledPlugins` and `extraKnownMarketplaces` from each file. Permission rules, hooks, `env`, and other keys are skipped, and marketplaces that a repository declares still are not added.

**Decision.** Deliver policy through server-managed settings and verify surface coverage first.